**Q: Checking my reading of `commit.md` in the claude-agent-sdk-python repo: Claude is told to make just one commit and write no commentary at all?**

That reading is correct. The task in `.claude/commands/commit.md` says, "Based on the above changes, create a single git commit," where the changes are the git state shown earlier in the file. It reminds Claude that it can call multiple tools in a single response and instructs it to "Stage and create the commit using a single message," so staging and committing happen together in one reply. Two prohibitions follow: "Do not use any other tools or do anything else. Do not send any other text or messages besides these tool calls." The requested output is therefore only the tool calls.